**Reference: the eight skills in the Rill plugin**

The Rill plugin for Claude splits its knowledge of the Rill business intelligence platform into eight specialized skills. Taken together, they span the full Rill development workflow.

| Skill | What it covers |
|---|---|
| `rill-development` | Project structure and development patterns |
| `rill-model` | Data models, with incremental and partitioned loading |
| `rill-metrics-view` | Semantic-layer metrics views, with dimensions, measures and security policies |
| `rill-explore` | Interactive explore dashboards |
| `rill-canvas` | Free-form canvas dashboards, with charts, KPIs and custom Vega-Lite visualizations |
| `rill-connector` | Connector configuration |
| `rill-rillyaml` | Project-level settings |
| `rill-theme` | Theming |

Several topics are easiest to find by remembering which skill owns them. Incremental loading and partitioned loading both belong to `rill-model`, since they concern how data models are loaded. Security policies are covered under `rill-metrics-view`, alongside the dimensions and measures that make up a metrics view in the semantic layer. Custom Vega-Lite visualizations and KPIs (key performance indicators) are part of `rill-canvas`, whereas the interactive dashboard type has a skill of its own in `rill-explore`.

Two skills look at the project broadly and are easy to confuse. Questions about how a project is structured, or which development patterns to follow, fall to `rill-development`. Settings that apply at the level of the project fall to `rill-rillyaml`. Configuring connectors is the job of `rill-connector`, and theming is handled by `rill-theme`.